**Cloudinary plugin: sample requests for uploads, URLs and analysis**

The Cloudinary plugin's listing on claude.com gives examples of tasks a user can ask Claude to perform. One is an upload: "Upload this image to my Cloudinary account". Another asks for a URL: "Generate a transformation URL that crops to 400x300 with face detection and auto quality". A third calls for analysis: "Analyze this product photo and suggest optimizations".